Two tickets reach a support engineer on the same morning, both reporting status 401 from a company's Zoom integration. One customer's setup had been working until today, and the other comes from a developer making a first request.

The authorization-patterns reference in the partner-built Zoom plugin for Claude (`anthropics/knowledge-work-plugins`) lists two common 401 errors, and the error name tells them apart.

`invalid_token` means the token expired or was revoked. The fix is to refresh the token or re-authenticate.

`unauthorized` means no token was provided. The fix is to include the Authorization header in the request.

The first customer's response reads `invalid_token`, so the engineer tells them to refresh the token or re-authenticate. The developer's response reads `unauthorized`, so the reply asks for the missing Authorization header. The status code is the same in both tickets, but the causes and fixes differ.